**Q: Can I tell Claude Code what to keep when it summarizes a long conversation, or is that entirely out of my hands?**

You have two controls. The summarizing step is called compaction, and Claude Code does it automatically as context fills up.

The first control is a "Compact Instructions" section that you add to CLAUDE.md, your project's instruction file. The second is to run `/compact` yourself with a focus:

```
/compact focus on the API changes
```

Both control what is preserved during compaction. They matter because the summary keeps your requests and key code snippets but may lose detailed instructions from early in the conversation.